**Sometimes Claude produces a file itself by using a tool during a chat. Does the Compliance API have a way to get at those, either the details or the file?**

Both are available. Anthropic's Compliance API calls these Claude-generated files, meaning files the assistant created via tool use, and serves them under a `generated-files` path with an identifier named `claude_gen_file_id`. One endpoint returns the metadata for such a file:

```
GET /v1/compliance/apps/chats/generated-files/{claude_gen_file_id}
```

A second endpoint, with `/content` at the end of the path, downloads the file's binary content:

```
GET /v1/compliance/apps/chats/generated-files/{claude_gen_file_id}/content
```